**`test_skill`: the full test request**

`test_skill` is a Python helper from the Claude Cookbook custom Skills tutorial (published October 15, 2025) that sends a prompt to an uploaded custom skill and returns Claude's response. It wraps one beta call in the Anthropic Python SDK, `client.beta.messages.create`, with `claude-sonnet-5-5` as the default model, `max_tokens` of 4096, the skill in `container`, the code execution tool and three betas.

```python
def test_skill(client, skill_id, test_prompt, model="claude-sonnet-5-5"):
    response = client.beta.messages.create(
        model=model,
        max_tokens=4096,
        container={"skills": [{"type": "custom", "skill_id": skill_id, "version": "latest"}]},
        tools=[{"type": "code_execution_20250825", "name": "code_execution"}],
        messages=[{"role": "user", "content": test_prompt}],
        betas=[
            "code-execution-2025-08-25",
            "files-api-2025-04-14",
            "skills-2025-10-02",
        ],
    )
    return response
```